**Two clusters, two pods each, one MCP tunnel (Claude Enterprise)**

*For redundancy I want the tunnel stack in two Kubernetes clusters with two pods apiece. Is the client limit per cluster?*

The limit is per tunnel, across all clusters and hosts. Each pod or host that runs the tunnel stack counts as one tunnel client, and a Claude Enterprise MCP tunnel allows 4 at a time. Your layout uses all four, which is one too many in practice. Run three at most, because a change can add one, and that would take four to five. Going over may not show up right away: above 4, a tunnel client can connect at first and then be refused at a later reconnection. Two pods in one cluster and one in the other stays within three.